**Getting coordinates that need no conversion**

Bounding boxes from the Claude API can be drawn without arithmetic when the uploaded image already has the dimensions Claude would shrink it to. For a 1920x1080 screenshot on the standard tier (all models other than Claude 4.7 and later), that means uploading a 1456x819 copy and marking that copy with the returned values unchanged. Only marks on the full-size original call for scaling, with `x_original = x * original_width / resized_width` and the same for y. This approach, resizing before sending, is the most reliable option for working with coordinates.